**Q: Can I get Claude Code to look through my repo and tell me what it would change before it edits anything?**

That is what plan mode is for. In Claude Code's plan mode, Claude is told to do its research without editing your source files. It reads the code, works out what needs to change, and then gives you a plan to review. Use it to scope a long task, such as a refactor that touches many files, before Claude writes a single line. If the plan has a gap or a mistake, ask Claude to fix it before execution begins.